**Q: What can the Agent SDK actually do with old conversations? Just list them?**

Listing is one of four jobs. The session management functions in the Claude Agent SDK (Python package `claude-agent-sdk`, v0.1.51 or later) work on sessions, the conversations the SDK has stored on disk, and let you:

- **List** a project's past sessions, with pagination and metadata such as branch, title and last-modified time.
- **Read** the messages of a stored session.
- **Organize** history by renaming, tagging and filtering sessions.
- **Fork** a session at any point.

Together these cover what a conversation history sidebar needs: showing the list, opening an entry, keeping the list tidy, and branching off from an earlier conversation.